**Claude keeps running `cd` into subfolders during my Claude Code session. Is there a stable directory value my hook can use?**

Yes, on Claude Code v2.1.359 or later. The hook input includes `session_root_dir`, the absolute path of the directory the session works from, such as its worktree. That value stays the same after Claude runs `cd`, whereas `cwd` reports the current working directory at the time the hook is invoked.

There are two cautions. When you need a subagent's own worktree, read `cwd`, since that is the field meant for that case. Also, Claude can move the session itself, so `session_root_dir` doesn't show that you approved the directory it names.